**Code review prep: can someone list the timeouts, caps and file path in Anthropic's Python orchestration mode example?**

The example, which builds a session-level subagent fan-out mode on the Claude API, is a single file with these settings near the top:

```python
client = anthropic.Anthropic()

MODEL = "claude-opus-5-6"
REQUEST_TIMEOUT_SECONDS = 600
BASH_TIMEOUT_SECONDS = 60
TOOL_RESULT_MAX_CHARS = 8000
MAX_SUBAGENT_TURNS = 1 if DOC_TEST_MODE else 15
MAX_MAIN_TURNS = 1 if DOC_TEST_MODE else 30
JOURNAL_PATH = os.environ.get("ORCH_JOURNAL") or "orchestration_journal.json"
```

In a normal run, with the `DOC_TEST_MODE` environment variable unset, the main loop gets 30 turns and each subagent gets 15. The request timeout is 600 seconds, the bash timeout is 60 seconds, and the tool result limit is 8000 characters. The journal path comes from the `ORCH_JOURNAL` environment variable and falls back to `orchestration_journal.json`.